`ANTHROPIC_ENVIRONMENT_KEY` and `ANTHROPIC_ENVIRONMENT_ID` are the environment variables to verify on the worker host when a self-hosted Claude Managed Agents (beta) worker that uses an environment key fails to connect. Both need to be set. The symptom is `workers_polling` remaining at 0 in the work queue statistics (spelled `workersPolling` in Java and PHP and `WorkersPolling` in C# and Go). Do not put `ANTHROPIC_API_KEY` on that host, because doing so exposes an organization-scoped credential to agent tool calls.